An expected output is missing from a file list taken the instant a Managed Agents session turned idle: timing can explain it. There may be a lag of a few seconds between the session going idle and its output files appearing in the session-scoped list. For Anthropic Java SDK code, this affects `client.beta().files().list` called with `FileListParams` using `.scopeId(session.id())` and `.addBeta("managed-agents-2026-04-01")`.